**Metering customers by visible text when Claude thinks**

*We resell access and meter each customer by counting the reply text they receive. With thinking on in the Claude API, will that still match what we're charged?*

It won't. The billed figure is `usage.output_tokens`, and it includes all of Claude's thinking, the reasoning done before the answer, whether the response shows that reasoning or not. A count of the text on screen therefore doesn't line up with it. Meter from `usage.output_tokens` instead. Adjusting the thinking `display` value doesn't close the gap either: `display` controls what you see of the thinking, and every value produces the same bill. Hiding the text saves nothing.